Hookify, a plugin in Anthropic's anthropics/claude-plugins-official repository, applies a change to a rule's state immediately. Once a rule is enabled or disabled, the new setting takes effect on the next tool use, and no restart is needed. The plugin's configure command repeats this in the summary that Claude shows after toggling rules: "Changes apply immediately - no restart needed".